Omar, a technical writer, edited a style-guide skill that he had shared with teammates. The next day several of them found it off in Claude. He wants to know whether his edit was involved or the timing was a coincidence.

An administrator can look up the `claude_skill_auto_disabled` activities at `GET /v1/compliance/activities` in the Claude Compliance API. These record skills that had been turned on automatically and were later turned off automatically. The `reason` field separates the cases:

- `"content_changed"`: a change to the skill was saved or attempted, or the skill was scanned again, and it could not be confirmed as still eligible to be on automatically.
- `"auto_enable_reverted"`: Anthropic turned off skills that had been turned on automatically, not in response to a change to this skill.
- `"unspecified"`.

Because "content_changed" also covers a rescan, it doesn't prove that Omar's edit was the cause.